The same inline MCP App can appear with a border in Claude on mobile and without one on web. That difference is the default when the developer hasn't stated a preference. To decide explicitly whether this in-conversation interface gets a border, assign `true` or `false` to `_meta.ui.prefersBorder`:

```json
{
  "_meta": {
    "ui": {
      "prefersBorder": true
    }
  }
}
```